Large-scale refactoring and targeted bug fixes call for different starting models on Claude Platform. Complex agentic coding such as the refactor points to the Opus line, while well-scoped work such as the bug fix points to the Sonnet line. In either case, the newest release has documented feature support, behavior differences and breaking changes to read first. The current versions share a number: the newest Sonnet is Claude Sonnet 5.6, and the newest Opus is Claude Opus 5.6. Organizations with a zero data retention (ZDR) arrangement should check the data retention requirements of Opus 5.6 before using it.